An approval written for one skill or sub-agent can end up running in every session that loads the hook, rather than only once that skill or sub-agent has started. This occurs after the hook is relocated to a plugin's `hooks` directory or to a host settings file, which is how an approval is preserved for **Auto mode** in Claude Desktop 19.9903.1 or later. For that reason, the first step is to review what the hook approves while it is still in the frontmatter's `hooks` key.